A live preview in Claude Managed Agents (beta) is incremental assistant text that a stream connection receives before the finished `agent.message` event. Its scope has two boundaries. It covers the single thread that the connection reads, and it covers text only. Outside those boundaries, and never previewed on that connection, are tool use, tool results, MCP results and activity of any kind on another thread. Watching a subagent's text as it is generated therefore requires a connection to that subagent's thread stream.